**Moving from Sonnet 5 to Sonnet 5.6: does a cache hit cost the same?**

*Both list $2 per million input tokens, so I assumed reads from the prompt cache match too.*

They don't match. In Claude prompt caching, the price of a cache read depends on the model. The standard rate is 0.1 times the base input price, which puts Claude Sonnet 5 at $0.20 per million tokens. Claude Sonnet 5.6 uses 0.05x, or $0.10.

Two groups of models depart from the standard rate:

- **0.05x:** Claude Opus 5.6, Opus 5.5, Sonnet 5.6 and Sonnet 5.5
- **0.025x:** Claude Fable 5.2, Mythos 5.2, Fable 5.1 and Mythos 5.1

Every other model uses 0.1x. Look up the multiplier again whenever you switch models, because no single figure covers them all.